**Q: I bounce between Claude and Notion all day. Is there a way to have the app open inside Claude so I can edit things myself while we talk?**

There is, through interactive connectors. Anthropic announced that starting November 10, 2026, Claude's interactive connectors can open as full apps, either beside your conversation or in full screen. That lets you work in tools like Adobe, Atlassian, Box, and Notion in two ways: you can do the work in the tool yourself, or you can ask Claude to make changes with you. The change was announced alongside Claude Whiteboards, Claude Sheets, and Claude Data.